**Retiring the hand-kept change log**

Admins at a regional theater network note in a shared document whenever they change whose prompts to Claude get screened. Entries are often forgotten, and the developer who runs the screening server can't match traffic shifts to dates.

A Claude Enterprise organization already gets this history in its Activity Feed. Inference hooks, which send requests to your AI security server for allow or deny verdicts, record scoping changes there. Edits to the list of excluded roles show up as role permission changes, under two names:

```
rbac_role_permission_added
rbac_role_permission_removed
```

Look for those names to trace exclusion edits. The feed also records changes to the **Inspect** setting, which chooses between **Everyone except excluded roles** and **Only selected roles**, along with changes to which roles are inspected.